Statefulness is a design property of Claude Managed Agents (beta). A session, meaning a running agent instance within an environment, is long-running and resumes cleanly after a pause. Conversation history, sandbox state and outputs are kept server-side. That storage is the reason the product is not currently eligible for Zero Data Retention or for HIPAA Business Associate Agreement (BAA) coverage. Self-hosted Claude Managed Agents, where you store the data yourself, is the exception for Zero Data Retention.